**`Dictation error` messages in Claude Code for VS Code**

Three Claude Code messages in VS Code concern the speech service used for voice dictation: `Dictation error: The speech service refused the connection`, `Dictation error: The connection to the speech service was lost`, and `Dictation error: Couldn’t connect to the speech service`. All three are diagnosed the same way. Open the VS Code Command Palette, run **Claude Code: Show Logs**, and search the logs for the text `Speech-to-text`.